**`/apps/chat/projects` and the product dimension**

`/apps/chat/projects`, an organization analytics endpoint in the Claude API, does not support the product dimension. Sending `product` as an entry in `group_by[]`, or filtering on it through `filter[]`, causes the endpoint to reject it. This differs from Get Connector Usage (`GET /v1/organizations/analytics/connectors`), which accepts `product` both for grouping and for filtering and returns it on rows when the request grouped by it.